"Block Sensitive File Edits" is a protection hook recommended by the claude-automation-recommender skill in the claude-code-setup plugin. It is a Claude Code PreToolUse hook that blocks Edit/Write to three groups of paths: environment files (`.env`, `.env.local`, `.env.production`), secret files (`credentials.json`, `secrets.yaml`) and the `.git/` directory, which holds Git internals. Its stated value is preventing accidental secret exposure or git corruption.